**Q: My MCP server shows `! Connected · tools fetch failed` in Claude Code. Is it connected or not?**

It's connected, but the next part went wrong. That status in `claude mcp list` means the Model Context Protocol (MCP) server accepted the connection and then couldn't list its tools. It's distinct from `✔ Connected`, which is the status for a server that's ready to use.

To find out why, ask Claude Code for the error detail with `claude mcp get <name>`, using the name you gave the server when you added it. For a server you called `claude-code-docs`, that would be:

```bash
claude mcp get claude-code-docs
```